**I figured telemetry from the Claude Office add-in gets relayed through our Claude for Government host, so the collector only has to trust that server. Right?**

Not quite. When a **Telemetry endpoint** is set in Claude for Government, the Claude for Microsoft 365 pane (early access) on each user's device sends its telemetry directly to that collector. Two requirements follow. The collector has to be reachable from users' networks, since the requests come from their devices. It also has to accept cross-origin requests from your Claude for Government host, because that host is the add-in's origin. Confirm both before you deploy the add-in's manifest from the Microsoft 365 admin center.